An output memory store is the result of a dream, the research-preview Claude Managed Agents job that deduplicates and reorganizes agent memory. Once the dream's `status` is `completed`, the `memory_store` entry in `outputs` references this store, fully populated. It is an ordinary memory store in your workspace, open to review in the Claude Console or with the Memory Stores API. To keep it, attach it to future sessions as a `memory_store` resource, either replacing the input store or alongside it. To discard it, delete or archive it.